After changing some code, a QA engineer wants to replay the sample conversations without retyping them into a browser. The ACME retail example in Anthropic's anthropics/commerce-agents repository has a script for this:

```bash
scripts/smoke_chat.py --vertical retail
scripts/smoke_chat.py --vertical retail --merchant
```

The first command runs the three storefront turns from the retail README: asking for a tent, comparing the top two options, and adding one to the cart with a question about returns. The second runs the README's five turns for the merchant portal.

One portal step needs careful reading. The third turn is "Looks right — approve the restock." It applies nothing until the change is approved on its preview card, so an unchanged state at that point is expected. The fourth and fifth turns, about kids-room decor and recent sales movement, follow that approval.